How full a sprint is shows up in one heading that gives planned capacity in points, then sprint load in points with its percentage of capacity:

```markdown
### Planned Capacity: [X] points | Sprint Load: [X] points ([X]% of capacity)
```

The same plan has a per-person table of available days, allocation in points or hours, and notes like paid time off (PTO) or on-call, closed by a total row. Both belong to the template of the `/sprint-planning` skill in the product-management plugin of Anthropic's anthropics/knowledge-work-plugins repository.